**Q: I'm new to Claude Managed Agents. What's the first call I make to get somewhere for my agent's notes to live?**

Create a memory store, a collection of files that persists across sessions. In the Anthropic Python SDK the method is `client.beta.memory_stores.create`, called with a `name` and a `description`:

```python
from anthropic import Anthropic

client = Anthropic()
catalog = client.beta.memory_stores.create(
    name="Product Catalog Notes",
    description="Current promotions, sizing guidance, and stock notes.",
)
```

Keep `catalog.id`, because you use it as the `memory_store_id` when attaching the store to a session through `resources`, and again in `client.beta.memory_stores.delete(catalog.id)` when you are finished. Memory stores are in the Claude Managed Agents public beta. You need an API key with access to that beta, set as `ANTHROPIC_API_KEY`, and a recent SDK release such as `anthropic>=0.91.0`.